A freelance event organizer spends her mornings on small voice chores: ringing venues, turning recorded client meetings into text, and producing short spoken announcements. She wonders whether the assistant she already works in could take these on without her switching among separate tools.

Speko, a plugin listed in the Claude marketplace, covers all three. Its listing sums up the purpose as "Make phone calls, transcribe audio, and narrate text." These abilities depend on the connection: once Speko is connected to Claude, Claude can place a phone call, turn audio into a transcript, and read text aloud into an audio file. To set it up, she opens the Speko listing and uses its "Add to Claude" button, then asks for each task in plain language.